Connectors, which link Claude to outside systems such as a CRM or Google Drive, reach staff differently by plan. On the Claude Team plan, a connector added to the organization is available to all staff, so a limit on who uses it exists only as a rule in the organization's policy. On the Enterprise plan the limit can be an actual setting: custom roles can grant connectors, or individual actions within a connector, to specific groups.